After a warehouse reorganization, a site manager named Dele needs to hear how the floor staff are coping. He is unsure how to word the questions, and he knows from last time that a pile of comments is hard to turn into decisions.

Polly, a plugin in the Claude marketplace, lists capabilities for both ends of that job. Before anything goes out, it can help draft questions, activities and engagement formats. Once people have answered, it can retrieve responses and results, summarize feedback and identify themes. Its listing also says that it can "Turn team responses into clear insights and next steps". Dele could therefore use the Polly plugin in Claude to word his questions, pull the replies back, see which themes appear in them, and get next steps.